NHS numbers with Modulus-11 validation, names, dates of birth, MRNs, emails, phone numbers and postcodes are all kinds of patient identifier or personal data that can appear in text. Each of these categories is on the list of values swapped for labelled placeholder tokens by a plugin on the Claude marketplace. The plugin that covers them is Redacta, which pseudonymises text on-device.